# Converting a Captured HTTP Request into a Claude Tag `bearer` Credential

A developer has a working request to an internal metrics service and wants Claude to authenticate the same way. The tool is a `bearer` Bundle credential in the Claude Tag API (beta, Claude Enterprise organizations only), which adds HTTP headers to Claude's request and overwrites any with the same name.

```
GET /reports/daily
Host: metrics.example.com
Connection: keep-alive
Authorization: Bearer YOUR_TOKEN
X-Team-Key: YOUR_KEY
```

**Sort the headers.** `Host` and `Connection` can't be set by the credential. The same holds for `Content-Length`, `Keep-Alive`, `TE`, `Trailer`, `Transfer-Encoding`, `Upgrade` and anything starting with `Proxy-`. That leaves two headers.

**Move the destination.** The host name goes into `allowed_hosts`, the required list of hosts that get the credential. The path suggests a limit in `path_prefixes`, an optional list; without it, every path would get the credential.

**Copy values whole.** Everything after the header name goes into `value`, including the scheme word `Bearer`. The space that follows the colon must not be copied, because a value can't start or end with a space.

```json
{
  "display_name": "Metrics reports",
  "allowed_hosts": ["metrics.example.com"],
  "path_prefixes": ["/reports"],
  "auth": {
    "type": "bearer",
    "headers": [
      {"name": "Authorization", "value": "Bearer YOUR_TOKEN"},
      {"name": "X-Team-Key", "value": "YOUR_KEY"}
    ]
  }
}
```

**Check for repeats.** Each entry in `headers` requires a `name` and a secret `value`. The API ignores case in names and allows each name once per credential, so `X-Team-Key` and `x-team-key` can't both appear.